**Asking the backup model to work harder**

A spreadsheet-formula helper calls claude-sonnet-5-5 on Microsoft Foundry with no effort setting. For refused requests that it resends to another model, the developer wants to set an effort level, but `output_config` is among the fields that must match the original.

Fallback credit on Claude Platform (beta, header `fallback-credit-2026-07-01`), where a retry redeems a token from a refusal, makes an exception for effort. On the Claude API, Claude Platform on AWS and Microsoft Foundry, the retry can change, add or remove the top-level `output_config.effort`. The helper can therefore add it on the second call.

Two cases cancel the exception: the token came from a message thread, or the retry also has to leave out `thinking` or `output_config.task_budget`. The permission is stated for those three platforms only, so a port to another cloud shouldn't rely on it.